**I've just been handed the budget for our retail agent and I'm new to all this. Where is the biggest saving likely to be?**

Look at prompt caching first, which lets a request reuse the opening part (the prefix) that it shares with an earlier request. Anthropic's "A guide to the anatomy of effective commerce agents" (September 2, 2026) names it the largest cost-reduction candidate and says commerce traffic suits it well. Writing to the cache carries a premium of roughly 1.25x, but the guide says a cached prefix pays for itself on its second use. Volume helps too: according to the authors, customer-facing applications with heavy traffic can reach very high cache levels on the default 5-minute cache expiration, which is also the cheapest option.